`client.beta.sessions.create` takes an agent, an environment and a `resources` list in the Python SDK for Claude Managed Agents. In this example the list contains one writable memory store (public beta, text documents that persist across sessions), where `store` is a previously created store:

```python
session = client.beta.sessions.create(
    agent=agent.id,
    environment_id=environment.id,
    resources=[
        {
            "type": "memory_store",
            "memory_store_id": store.id,
            "access": "read_write",
            "instructions": "User preferences and project context. Check before starting any task.",
        }
    ],
)
```

Here `"read_write"` matches the default, and `instructions` is optional. Stores attach only at this creation step.